`"updates"` is a beta value for `display` in the Claude API's `thinking` field, and it shows progress updates, the notes between tool calls on models that write them. It works only when the request sends the `thinking-display-updates-2026-08-18` beta. A request that uses `"updates"` without the beta fails with a 400 `invalid_request_error`, the same one that an unknown `display` value causes:

```text
thinking.{type}.display: Input should be 'summarized', 'omitted'
```